**A tour of the anthropic-sdk-typescript workspace**

At the root of anthropics/anthropic-sdk-typescript is `@anthropic-ai/sdk`, the official TypeScript SDK for the Claude API. Its helpers, streams, tool runners, credentials and middleware are written by hand and layered over generated code. Five platform clients sit beside it and ship as separate packages:

```
packages/aws-sdk
packages/bedrock-sdk
packages/foundry-sdk
packages/google-cloud-sdk
packages/vertex-sdk
```

The first thing that binds these packages together is the workspace. The whole repository is a single pnpm workspace, configured in `pnpm-workspace.yaml`, and the root `package.json` is the only one that pins `packageManager`.

The second is shared code. Every `packages/*/src/internal` is a symlink pointing to `src/internal`, so the platform packages see the same internal files as the root. This limits what those files may depend on: nothing in `src/internal/` can import from `src/resources/` or `src/lib/`, or the platform packages fail to build. Within `src/internal/utils/`, four primitives are hand-written, namely `backoff`, `async-queue`, `promise` and `abort`.

The third is the test script. `./scripts/test` runs vitest at the root and then moves through each platform package. Arguments added to the command affect only the root run. A contributor who types `./scripts/test tests/lib/parser.test.ts` gets a narrowed root run, and the platform packages' suites still run after it.